# Troubleshooting: an MCP elicitation form ignores a number default

**Symptom.** A Model Context Protocol (MCP) server uses elicitation, the feature for requesting user input on demand, and sets `default` on a numeric field. The user's form does not show the value.

**Check 1: does the client support defaults?** The proposal SEP-1034 says that clients supporting defaults SHOULD pre-populate form fields, while clients lacking support MAY ignore the field entirely. An unfilled field can therefore be permitted behavior. Before SEP-1034, `BooleanSchema` alone supported defaults in elicitation requests; the proposal added them to `StringSchema`, `NumberSchema` and `EnumSchema`.

**Check 2: does the value match the type?** A default must match its schema type. SEP-1034 defines the numeric schema this way in TypeScript:

```typescript
export interface NumberSchema {
  type: "number" | "integer";
  title?: string;
  description?: string;
  minimum?: number;
  maximum?: number;
  default?: number;
}
```

A quoted value breaks that rule:

```typescript
{ type: "integer", title: "Copies", default: "2" } // string, does not match
{ type: "integer", title: "Copies", default: 2 }   // number, matches
```

**Check 3: is a default expected on every field?** It is not required. The field is optional, which maintains full backward compatibility, so a property without `default` is valid.

**Check 4: which document is being followed?** SEP-1034, "Support default values for all primitive types in elicitation schemas", is a Standards Track proposal by Tapan Chugh, created on 2025-07-22 and now Final. It is preserved as a record of the accepted design and omits later protocol changes. When behavior differs from its text, consult the current MCP specification and its changelog, which are authoritative.